**`forceLoginMethod` and `forceLoginOrgUUID` in Claude Code settings don't fully cover Claude Desktop**

`forceLoginMethod` and `forceLoginOrgUUID`, when set only in Claude Code's managed settings, leave a gap in Claude Desktop. A developer who already uses a Claude API key or a Claude Console account in the app can go on running Code tab sessions with it. Closing the gap means also deploying `forceLoginOrgUUID`, with your claude.ai organization ID, in the Claude Desktop policy (in `HKLM` on Windows; v1.2581.0 or later). At its next launch the app stops using that API key or Console account, unless the policy itself selects the Claude API.